# Choosing an authentication method in `@anthropic-ai/vertex-sdk`

The `AnthropicVertex` client, from Anthropic's TypeScript/JavaScript SDK for reaching Claude through Google Vertex AI, can authenticate in three ways. They differ in how much of the credential setup the application supplies.

**Default authentication** fits when the standard Google Cloud authentication flow is enough. The client follows that flow automatically, so no authentication option is needed. The constructor can still name the region and the project.

```js
import { AnthropicVertex } from '@anthropic-ai/vertex-sdk';

const client = new AnthropicVertex({
  region: 'global',
  projectId: 'my-project-id',
});
```

**The `googleAuth` option** fits when authentication needs customizing, for example to use a service account key file. Its value is a `GoogleAuth` instance from `google-auth-library`.

```js
import { AnthropicVertex } from '@anthropic-ai/vertex-sdk';
import { GoogleAuth } from 'google-auth-library';

const client = new AnthropicVertex({
  googleAuth: new GoogleAuth({
    scopes: 'https://www.googleapis.com/auth/cloud-platform',
    keyFile: '/path/to/service-account.json',
  }),
  region: 'global',
  projectId: 'my-project-id',
});
```

**The `authClient` option** fits advanced cases such as service account impersonation. The application builds an `AuthClient` first and then hands the finished object to the constructor. For impersonation, `google-auth-library` supplies the `Impersonated` class, which takes a client obtained from `GoogleAuth` as `sourceClient` and the account to impersonate as `targetPrincipal`.

```js
import { AnthropicVertex } from '@anthropic-ai/vertex-sdk';
import { GoogleAuth, Impersonated } from 'google-auth-library';

const authClient = new Impersonated({
  sourceClient: await new GoogleAuth().getClient(),
  targetPrincipal: 'impersonated-account@projectID.iam.gserviceaccount.com',
  lifetime: 30,
  delegates: [],
  targetScopes: ['https://www.googleapis.com/auth/cloud-platform'],
});

const client = new AnthropicVertex({
  authClient,
  region: 'global',
  projectId: 'my-project-id',
});
```

| Need | Constructor option |
|---|---|
| Standard Google Cloud flow | none |
| Custom `GoogleAuth` settings, such as a key file | `googleAuth` |
| Pre-configured `AuthClient`, such as an impersonated credential | `authClient` |